# How to Work Through a research-start Roadmap as a Clinic Student

You have a research roadmap from the research-start skill in the legal-clinic plugin of Anthropic's claude-for-legal repository. Begin with its banner, "RESEARCH ROADMAP — LEADS, NOT AUTHORITIES". Nothing beneath it is a verified citation. Confirming currency, applicability and accuracy is your job, and so is finding the actual cases. The banner tells you to expect some wrong or outdated items, since the document maps where to look and does not stand in for looking.

The roadmap sets this order of work:

1. Read a secondary source to get the framework.
2. Find and read the primary statutes, confirming that the roadmap's citations are current.
3. Run the searches and find the leading cases.
4. Put everything through a citator, which verifies that it is good law, before relying on it.
5. Once you have the rule, come back and run `/memo` to scaffold your analysis.

Source tags help you decide what to check first. Each suggested citation is labeled with its origin, and those tagged `verify`, namely `[web search — verify]` and `[model knowledge — verify]`, carry higher fabrication risk according to the skill. Start there. The skill tells Claude never to strip or collapse these tags, so that you can see which leads are raw research and which are model guesses to test against a primary source.

A notice headed "Cite verification — required before use" ends the template. It states that an AI model generated the citations and that they have not been verified. Before you rely on any case, statute or rule, or include it in client work, run it through Westlaw, CourtListener or your clinic's research platform for accuracy and current good-law status. Flag unverified citations to your supervisor.